`/login` re-authenticates you in Claude Code. Run it when Claude Code asks you to log in again after a session, which may mean that your OAuth token, the credential from your browser sign-in, has expired. If the prompts come back frequently, check that your system clock is accurate. Token validation depends on correct timestamps.